An instructor preparing a workshop on monitoring AI apps uses a toy pet-name generator as the class project. His quiz has a true-or-false item: organizations under HIPAA can't send any Claude trace data to an outside dashboard. He needs the answer key to be right.

The item is false as worded, and the explanation has two parts. OpenTelemetry API tracing, the feature that sends spans (records of model requests and tool uses) from the Claude API to an OTLP endpoint, has the HIPAA status "Not eligible". HIPAA organizations can still export metadata.

A related symptom makes a good follow-up question. If a destination is set to **Full content** and its spans have no prompts or responses, the organization might have a HIPAA or FERPA data-handling restriction with Anthropic. Zero data retention is a separate status, and tracing is eligible for it, with restrictions on Covered Models.